Claude Meetings behaves differently when a Google Meet call includes outside guests. On such calls, Claude still takes notes, but it does not reply in the call chat. Anthropic stated this limit when it announced the beta of Claude Meetings on November 12, 2026, for Claude Team and Enterprise plans.